Lena built a small watcher that messages her operations team whenever a Slack channel's Claude configuration gets a newer timestamp. The team complains of alerts where nothing looks different, and once a Bundle was attached with no alert at all.

Both results match how `updated_at` works on a Slack channel object in the beta Claude Tag API. The date-time records when Claude Tag's record of the channel last changed. It moves on every change to a setting, but it can also move when something that no response holds changes. A later value therefore means "read the channel again", not that a setting changed. Attaching or detaching a Bundle does not by itself move `updated_at`.

Lena should treat a newer timestamp as a cue to read the channel again, compare `settings` with her saved copy, and alert only on a real difference. The timestamp cannot serve as her signal for Bundle changes.